`max_items` is an optional Number argument of `anthropic_beta_rbac_role_permissions`, the data source in the public beta Anthropic Terraform provider that lists an RBAC (role-based access control) role's permissions. It sets the maximum number of items to fetch. When it is left unset, or given the value 0, the data source fetches all items. This block fetches at most 10:

```hcl
data "anthropic_beta_rbac_role_permissions" "example" {
  rbac_role_id = var.rbac_role_id
  max_items    = 10
}
```